**Q: My build script calls `unshare -r` under srt on Linux. Is there a setting that permits it, and what does it cost me?**

The setting in Anthropic Sandbox Runtime (`srt`) is `allowNestedUserNamespaces`, a Linux boolean that defaults to false. It lets the sandboxed command create user namespaces of its own, which by default it cannot do.

The project's README says to turn it on only where commands have to sandbox themselves that way: a browser with its namespace sandbox, rootless podman or buildah, a nested bubblewrap, or `unshare -r` in a build script. The cost is that you must treat `denyWrite` (the list of paths denied for writing) and the mandatory denies as not holding against any command run under it.

It can be given for a single command, in the configuration passed to `wrapWithSandbox`.